"Share" is an item in the three-dot menu (...) next to a skill you created in Customize > Skills, on Claude Team and Enterprise plans. Selecting it lets you choose recipients, and clicking "Share" finishes the action. You can enter names or emails to share with specific people. The other choice is a group that your organization has already set up, which is limited to Enterprise plans and requires the "Share with groups" toggle.